`diagnostics`, when present in a Claude API request, tells cache diagnostics to store a fingerprint of that request, a lightweight record used later to find where a prompt prefix diverged. The object is itself the opt-in, and a request sent without it has nothing stored. For that reason it belongs in the request on every turn of a conversation, including turns that seem healthy, and not just on the turn under investigation.